Raj finishes installing Claude Desktop on Windows while a terminal window from earlier in the day is still open. In that window, PATH looks exactly as it did before the install, and he wonders whether the installer failed or whether he should edit the variable by hand.

PATH is the environment variable that tells a terminal where to find commands, and updates to it apply only to new terminal sessions. A window that was already open keeps the old value. For this Windows-specific symptom, the fix is to open a new terminal window and work from there. Raj leaves the old window alone, opens a fresh one, and checks PATH again in it.